Visitors to a science museum question a guide app for an hour or more, and each question is followed by a hint like "The visitor is now in the fossil hall." The developer worries that when a hint expires, the whole tour will be processed again at full length.

On the Messages API with Claude Sonnet 5.6, such hints are turn-scoped system messages (`clear_at: "next_user_message"`, in beta with the header `mid-conversation-system-clear-at-2026-08-21`). The request that appends the visitor's next question clears the hint, and the prompt cache survives it: a `cache_control` breakpoint on the turn that preceded the hint still matches, and so does one placed earlier. For the smallest amount of rework, set the breakpoint on the last block of that preceding user turn. The only thing then reprocessed from the existing history is the single assistant reply sitting between the cleared hint and the new question.